Elena uses Claude Desktop with a Claude API key and has never chosen a model by hand. After an update she saw a different model selected than she was used to, and noticed that it matched the one her terminal sessions start with.

The third-party (3P) notes for Claude Desktop v18.57950.1 (2026-12-08) account for this. With a Claude API key or Console sign-in, the default model changed to match Claude Code in the terminal, instead of the newest model. Two things were left unchanged: a model that the person had picked, and an administrator's model list. Elena was affected because she relied on the default. If she wants a particular model, such as the newest one, she can pick it herself. A colleague who had already picked a model kept that choice.